**Litigation Legal plugin as a starting point**

The Litigation Legal plugin is the suggested place to begin when drafting a legal research memo in Claude Cowork. Installing it is optional. In organizations where an admin manages plugins and Litigation Legal has not been made available yet, the user can skip that step, because the research memo prompt works without the plugin.